**Is `/big-bets` in Claude Code just for company codebases? All I have is a side-project idea and no repo yet.**

It suits work and personal projects alike, whenever you're deciding which large job to take on next, and a repository is optional. Typical situations:

* **An idea, with or without a repository**: describe it to see its possible worth and its rank against other jobs.
* **A growing cost**: find work that lowers one of your largest bills.
* **Lost revenue**: find work that collects unbilled revenue or keeps customers from leaving.
* **A goal that seems out of reach**: see what Claude could build and how long it would take compared with a human team.

The command is in public beta on some plans and unavailable in organizations with the HIPAA configuration.